The dd-meeting-prep skill from Anthropic's anthropics/financial-services repository ends its management presentation questions with two groups. Financial Deep-Dive asks management to walk through the margin bridge, explaining what has changed and why, and then covers one-time or non-recurring items, maintenance versus growth capex (capital expenditure), and working capital seasonality. Forward Look asks for a walk through next year's budget or plan, the assumptions that management is most and least confident in, and what would need to go right or wrong for the company to significantly beat or miss plan.